**Q: I'm new to this. A friend told me Reddit MCP Buddy can show a subreddit's newest posts or its top posts, and that search isn't stuck inside one community. Did she get that right?**

She did. Reddit MCP Buddy, the Claude marketplace plugin for using Reddit in Claude Desktop, can browse any subreddit (a Reddit community) with four sorting options: hot, new, top and rising. New and top, the two your friend mentioned, are both on that list. Its search is also broad, since the plugin's listing says it can "Search Reddit content across all communities." The plugin's tools include `browse_subreddit` and `search_reddit`.